# Decision guide: which `sshTransport` value to set in Claude Desktop

Claude Desktop can connect to the host of an SSH remote session with the device's OpenSSH client or with its own built-in SSH client, also called the built-in library. The `sshTransport` setting, available in Claude Desktop 1.52386.0 or later, selects one client for every host.

**You accept the platform's default.** Leave the setting unset or use `auto`. On macOS and Linux this means the device's OpenSSH client, with the Kerberos (GSSAPI), certificate, and `ssh_config` support of your own OpenSSH build. On Windows the default varies by host.

**You want OpenSSH for all hosts.** Set `system-openssh`.

**You want the app's own client for all hosts.** Set `builtin`.

**Your users installed Claude Desktop from the Microsoft Store.** The built-in client connects unless the value is `system-openssh`. Weigh that choice first, because the Store app with `system-openssh` can't ask for a password, a one-time code, or a key passphrase. Users need a sign-in method with no prompt, such as a key held by the SSH agent. The app also can't ask about a host key that isn't on record, so users should connect to each host once from a terminal before adding it in the app.

Two cautions apply to any rollout:

- An unrecognized value, including a misspelling, selects the built-in client, so check the spelling before you deploy.
- A new value affects only new connections. Sessions that are already connected stay on the client that they started with.